Higher token consumption in a back-and-forth coding session, compared with a task handed once to an agent that then works alone, is a known tendency of Claude Opus 4.8. Multi-turn synchronous sessions tend to cost more tokens than single-turn asynchronous runs, mainly because the model does more reasoning after a user speaks. The extra spend can bring benefits: during lengthy interactive coding work, Claude Opus 4.8 may stay more coherent over a long horizon, follow instructions better, and code more capably.